A Model Context Protocol (MCP) server that becomes popular can go from a handful of connected clients to thousands, and one running instance of the server can't carry all that traffic. The usual fix is to start several instances of the same MCP server and place a load balancer in front, so that clients connect through the load balancer and it shares their requests among the instances. This arrangement is called horizontal scaling.